For explicit control over when Claude Code compacts, you can switch off automatic compaction and idle compaction and run `/compact` yourself at the moment you choose. The environment variable for this is `DISABLE_AUTO_COMPACT`, given the value `1`. It takes priority over the `autoCompactEnabled` setting. Placed under the `env` key of `~/.claude/settings.json`, it applies each time `claude` runs.

```json
{
  "env": {
    "DISABLE_AUTO_COMPACT": "1"
  }
}
```